**Q: I've written pitch books for years. Does ib-check-deck's terminology reference ban "best-in-class" outright, and are words like "several" at least still fine?**

Neither belief matches the IB Terminology Reference, the investment banking (IB) wording guide in the ib-check-deck skill of the pitch-agent plugin (GitHub repository anthropics/financial-services). The pattern it says to avoid is superlatives without evidence, and its example is that "best-in-class" requires supporting data. The phrase comes with a condition and is not banned. "Several", on the other hand, is named as a vague quantifier, together with "some" and "many". The reference says to replace these with specific numbers.